**Q: To save tokens, can I send just the last few messages when a conversation switches over to Claude Sonnet 5.6? We're also moving to a different account.**

A: No on the trimming: when a conversation changes models, send the full history. That holds for every starting model in a Messages API migration to Claude Sonnet 5.6.

The account move needs care as well. If you're migrating from Claude Sonnet 5, 4.6, 4.5, 4, or Claude Haiku 4.5, replay stored conversations through the account that produced them, not the new one. That account step isn't listed for migrations from Claude Sonnet 5.5 or Claude Haiku 5.5, although those still send the whole history on a model change.